**Going beyond prompts and tool calls**

Prompts and tool calls are what Inference hooks hold by default while an organization's AI security server decides to allow or deny them. Bringing uploads under that review, along with their Microsoft Purview sensitivity labels, takes a separate capability called file checks. It has beta status, and as part of Inference hooks it exists only for Claude Enterprise organizations. Setup includes a step named **Turn on file checks (beta)**, and configuration requires the `organization:manage` permission in claude.ai. Only the Owner and Primary owner roles hold that permission; the Admin role lacks it.